**Skills and plugins for centralizing conventions**

Skills and plugins are two Claude Code mechanisms for taking conventions out of always-loaded CLAUDE.md files. A skill is reference material that Claude loads only when it is relevant to the task. A plugin is a versioned bundle of skills, hooks, and commands that a platform team owns centrally, and the team can install it for everyone through managed settings.